**Already registered in SPIRE, or not yet?**

Before writing an Anthropic federation rule for a SPIRE workload, find out whether the workload has a registration entry, the record that maps its runtime selectors to a SPIFFE ID. Calling the Claude API requires such an entry for every workload. An existing entry can be used as it stands: note its SPIFFE ID. A workload without one has to be registered. Either way you end up with a URI like `spiffe://prod.example.com/ns/inference/sa/worker`, and that URI is what you use in the rule's `subject_prefix`.